**Should I set otlpAttrMaxChars to the maximum to capture full API bodies?**

*I've added `rawApiBodies` to `otlpContentCapture` in Claude Desktop on 3P and want complete request bodies. Can I just set the length limit to 15,000,000 and forget it?*

Don't use the maximum. Set `otlpAttrMaxChars` (the captured-content length limit in characters, since version 2.31226.0) just above your longest body. Going too low has a cost as well: when the limit cuts a request body, the newest messages are the part that is lost.

Check the collector side too. Keep its request size limit at a few times your longest body. A collector refuses any export that exceeds its limit, and every event in that refused export is lost, not only the oversized one.